`useAutoModeDuringPlan` is the setting that controls whether auto mode's classifier reviews calls during the Claude Agent SDK's `plan` mode. The review is on by default. Setting `useAutoModeDuringPlan` to `false` turns it off, and the value can go in either the `settings` option you pass to `query()` or your user settings. From February 16, 2027, on Claude Code v2.1.348 or later, the review can also be off in sessions such as those on a cloud provider.